On the synchronous Messages API, 128K tokens is the most output that `claude-fable-5-2` can return, and that output is always text. The input side is broader, since a request may contain both images and text, and the context window reaches 1M tokens. The model that these limits describe is Anthropic's Claude Fable 5.2.